`/demand-draft` is the command for the demand-draft skill, which drafts demand letters in the litigation-legal plugin of the anthropics/claude-for-legal repository. Its argument hint lists a slug and two flags:

```
argument-hint: "[slug] [--skip-gate] [--version=N]"
```

The same `[slug]` placeholder names the folder `demand-letters/[slug]/`, where the skill reads `intake.md` and writes its draft and checklist.